Values of `token_type` double as field names. On `GET /v1/organizations/analytics/cost` in Anthropic's Usage and Cost Analytics API, each value of this dimension is the name of the matching field in the `GET /v1/organizations/analytics/usage` response.

```
GET /v1/organizations/analytics/cost
  group_by[]=model
  group_by[]=service_tier
  group_by[]=token_type
```

A cost row whose `token_type` names `output_tokens` is therefore divided by the `output_tokens` count from the usage report, giving the Claude API rate for output in cents per token. The same lookup applies to the other token types.